After a podcast network points its episode-tagging service at a different Claude model, every request comes back with a 400 error. The service had required Claude to pick a single tagging tool for each episode, and nothing else in the request changed.

The likely cause is the `tool_choice` type. The types `any` and `tool` make Claude call a tool, and Claude models without forced tool use return a 400 error for both. On those models, the way to limit tool calls in the Claude API is the `auto` type with parallel tool use turned off:

```json
{"type": "auto", "disable_parallel_tool_use": true}
```

This value of `tool_choice` gives a different guarantee. It allows at most one tool call per response rather than exactly one, so Claude can answer in plain text without calling any tool. The tagging service needs a branch for responses that contain no `tool_use` block.